**Q: My understanding is that payroll-prep compares this run with last period and explains big swings. True? And will it say if I can cover it?**

True. The payroll-prep skill in Anthropic's small-business plugin tells Claude to compare the run against the prior period and explain any move over 10%. Its example is a payroll that jumped USD 4,000: there is a reason, and the owner should hear it from the skill rather than find it in the bank balance. Whether you can cover the run depends on what Claude can see. With cash data available, Claude says whether the run clears. Without it, Claude says plainly that the data isn't available instead of implying the run is fine.